Oksana's team runs a Java backend for a chain of bike workshops. They let Claude call their booking and parts functions through the Claude API, and the supporting code has grown: a loop that checks why Claude stopped, runs the function and pushes the result back, plus a handwritten JSON schema for every function. It feels like writing the code twice.

The tool runner addresses both complaints. It ships in beta in the Claude SDKs for TypeScript, Python, Ruby, C#, Go, Java and PHP, so her language is covered. A tool is a function exposed to Claude, and with the runner each tool is defined once. The runner then handles the entire tool use / tool result loop internally, meaning the back-and-forth of Claude requesting a call and receiving its output. The team should note its beta status, and running the loop by hand remains an option.